The core prompt-caching practices for the Claude API number three. Cache health is re-verified after every change, not just at setup. The developer knows what a healthy cache loop looks like in the usage fields of responses, such as `cache_read_input_tokens`. When cache reads drop, the specific invalidator, meaning the particular thing that caused cached content to stop being reused, is hunted down.